"Where do I plug in our own network layer?" asks a new hire at a parcel-locker company. The locker controller is in Go, the courier scheduling service is in Java, and the customer portal is in PHP. All three call Claude, and each has an HTTP client the team already maintains.

All three Anthropic SDKs accept a custom HTTP client, and the moment to supply it is the creation of the SDK client. The spelling differs:

- Go takes it through `option.WithHTTPClient()`.
- Java takes it through `ClientOptions.builder().httpClient()`.
- PHP takes it as `requestOptions: ['transporter' => $httpClient]`, where `$httpClient` is the portal's own client.

PHP is the easy one to miss in a search, since its key is `transporter`. In every case the custom client sits at the end of the chain: registered SDK middleware runs its "before" code first, and only then does the HTTP client get the request.